Cox Automotive applies Claude to its own internal data governance as well as to customer-facing products. Its system starts from sparse metadata and generates comprehensive descriptions of the datasets held in the company's enterprise data platform. According to Anthropic's case study, this improved foundation enables teams across Cox Automotive to better understand and use data assets, which reduces friction and creates a flywheel effect for further AI applications.